**Stopping DNS rebinding against an MCP webhook server**

An attacker can make a hostname resolve to a public address while a subscription is being created and to a private address once deliveries start, so a check made only during `events/subscribe` is insufficient. A server implementing the MCP Events extension (SEP-3415, Final, created 2026-10-05) counters this when it delivers. It looks up the hostname, tests the IP against its blocklist, then opens the connection to exactly that IP while keeping the original name in TLS SNI and the `Host` header. This mandatory step is delivery-time callback URL validation.